Each time a reply went slightly wrong, the engineer maintaining a recipe app's assistant added another sample answer or another paragraph of rules. The instructions are now enormous, and he wonders what all of it costs.

Anthropic's guide "Best practices for prompt engineering for 2026" identifies this as a challenge of advanced prompt engineering: it adds context overhead through additional token usage. Tokens are the units of text a model processes, and the guide points out that examples, multiple prompts and detailed instructions all consume them. It calls context management "a skill in its own right."

Its advice is to use techniques when they make sense and justify their usage. The engineer can go through his samples and rules, asking of each whether it solves a real problem, and drop those that don't. For comprehensive guidance on managing context, the guide points to Anthropic's blog post on context engineering.